An 8px spacing grid and animation at 60fps are the two numeric design targets for the JIRA-like app that an autonomous coding agent builds in Anthropic's AWS re:Invent 2025 demo. The remaining requirements include a forest canopy color palette used consistently across the interface, focus states that can be seen on all interactive elements, and a dark theme polished enough to be "not an afterthought." These are the visual-design success criteria of the Canopy build plan, kept in the archived GitHub repository anthropics/riv2025-long-horizon-coding-agent-demo.